Someone at a bug-triage vendor remembers signing a no-retention agreement with Anthropic some time ago. Now the Verification Portal shows terms to accept, plus a prompt offering to link the vendor's organization to another one.

Both details call for a pause. On Claude Platform, a company should ask its Anthropic account team before accepting the **Platform Zero Data Retention terms** in these cases:

- It accepted zero data retention (ZDR) terms earlier, or it has only non-promptable offerings. The terms might not be needed.
- The portal offers to link its organization to another one. The company can't undo a link itself, and accepting in one linked organization can also turn on ZDR in the others.

A portal that doesn't show the terms at all is another reason to ask first.